**Test plan: feature interactions with the refusal fallback middleware**

*System under test:* Python and TypeScript services that call Claude's beta Messages methods through a client with client-side fallback, the beta SDK middleware that retries refused requests on a list of fallback models.

| # | Setup | Expected result |
| --- | --- | --- |
| 1 | Request sets `fallbacks` on the client that has the middleware | An error is raised |
| 2 | Same request on a client created without the middleware | No conflict with the middleware; this is the required route |
| 3 | Refused request has `speed: "fast"` (fast mode); fallback model lacks fast mode | The retry still carries `speed: "fast"` and can fail |
| 4 | As test 3, with the setting removed for that fallback model | The retry goes out without `speed: "fast"` |
| 5 | Refused request continues a message thread | The retry fails |
| 6 | TypeScript stream, Claude Haiku 5.5 refuses | No retry |
| 7 | Python stream, Claude Haiku 5.5 refuses before any output | Retry can happen |
| 8 | Python stream, Claude Haiku 5.5 refuses after output began | No retry |

**Notes.** Run test 5 through the SDK tool runner with default settings, since it uses message threads unless changed. Tests 6 to 8 exist because Claude Haiku 5.5 refusals have no credit token. C#, Java, and Ruby follow the TypeScript result; Go and PHP follow Python's. In each streaming test, assert that the app checks the stop reason.

**Static check.** Resumable Messages can't be combined with the middleware. Fail the build if a client with the middleware is used with `resumption` turned on or with the SDK helpers' automatic resume.